Page 1 of a report built by the S&P Global earnings-preview-single skill is the "Cover & Thesis" page. It opens with the yellow, centered AI disclaimer banner. Below that is a header giving the company name with its ticker, the industry and the report date. The title is thematic and specific to the quarter being previewed; the skill's example is "Walmart Inc. (WMT) Q4 FY2026 Earnings Preview: Holiday Harvest — Can Furner's First Print Confirm the $1T Thesis?"